`.OfType<TextBlock>()` filters the response in the Claude C# SDK's raw-schema example for structured outputs, the feature that makes Claude's reply follow a JSON schema. It runs after `.Select(block => block.Value)` has unwrapped the content blocks returned by `await client.Messages.Create(new MessageCreateParams { ... })`. The first match supplies `Text`, which `JsonSerializer.Deserialize<JsonElement>` parses.

```csharp
if (response.Content.Select(block => block.Value).OfType<TextBlock>().FirstOrDefault() is { } textBlock)
{
    var contact = JsonSerializer.Deserialize<JsonElement>(textBlock.Text);
    Console.WriteLine(contact);
}
```